The Zoom plugin's review of Zoom's CRM-Sample, written in the phone skill's `crm-sample-validation.md`, found two routing problems in the sample. Its middleware matcher and route naming were inconsistent, with `/call-log` set against `/call-logs`. The route `/api/calls/[id]`, which the sample's modal uses, was missing. The Zoom plugin is a partner-built Claude plugin in the anthropics/knowledge-work-plugins repository.